A film festival programmer has a Claude Messages API script that slots screenings into venues, and she has three shortcuts in mind. She wants to compel Claude to call her venue lookup tool, to write the opening words of its reply herself, and to flip the reasoning mode back and forth depending on how hard each request looks.

Each shortcut works against thinking, the reasoning Claude does before it answers. Compelling the call is a forced tool call, and supplying the opening words is a prefill. Either one makes Claude skip thinking or makes the request return an error. The third shortcut hurts caching: when the `type` value inside `thinking` changes between requests, cached messages miss.

To keep the reasoning and the cache hits, she drops the forced call and the prefill and sends one thinking type, such as `{"type": "adaptive"}`, on every request.